Whether a Google Docs document has a readable structure, is accessible, and exports to a usable PDF or DOCX file are questions that one Claude marketplace skill is described as checking. Automations.app includes that check in its plugin Google Docs Skills - Automations.app, where the skill responsible for it is named google-docs-accessibility-and-export.